A market researcher lets Claude run long jobs without prompts. She notices that the website questions she used to answer have mostly stopped, and she asks IT whether something broke.

Nothing broke. Skip all approvals is the task mode in which Claude uses tools, edits files, and fetches web pages without asking, which can put organizational data at risk. Claude Desktop v20.10192.0 (2026-12-29) changed it in third-party (3P) deployments where the Enterprise Admin Console manages Claude Desktop: in tasks, it also covered Claude in Chrome. Where `autoModeEnabled` was `true` and the model supported Auto mode, Claude no longer asked about most websites. IT can check who manages the deployment, the value of `autoModeEnabled`, and whether her model supports Auto mode to confirm that these conditions apply to her.